Halfway through configuring an agent that audits a hotel chain's property listings, a Python developer is unsure where the list of helpers belongs, and where to switch on the mechanism for very large batches.

Both settings live in the `multiagent` parameter of `client.beta.agents.create` in Claude Managed Agents (beta). The block carries `"type": "multiagent_20261001"` and two sub-objects. `subagents` holds the roster, meaning the agents the coordinating agent can delegate to, in its `predefined_agents` list; `{"type": "self"}` there stands for copies of the agent itself. `workflows` controls dynamic workflows, whose runs handle work with many pieces, such as hundreds of documents, better than a roster does.

```python
multiagent={"type": "multiagent_20261001",
            "subagents": {"type": "enabled", "predefined_agents": [{"type": "self"}]},
            "workflows": {"type": "enabled"}},
```

The SDK sets the `managed-agents-2026-04-01` beta header automatically on `client.beta.agents.*` calls, and multiagent needs no additional header.